**Where Claude's remark and its tool call both appear**

Users follow a conversation more easily when Claude says what it is about to do, and with unforced tool use (`tool_choice` at `auto`, on any model) it often does so. One Messages API response can hold both the remark and the call. The remark might be `{"type": "text", "text": "I'll help you check the current weather and time in San Francisco."}`, followed by `{"type": "tool_use", "id": "toolu_01A09q90qw90lq917835lq9", "name": "get_weather", "input": {"location": "San Francisco, CA"}}`. The two blocks sit in sequence in the assistant message's `content` array.